A finance controller at a logistics firm, Deepak, is trying to work out which private Slack chats with Claude end up on the company's bill. The answer for Claude Tag, Claude in Slack, depends on the kind of conversation and on who is writing.

One-to-one DMs are a separate surface from channels. When a member who has connected a Claude account sends a DM, it runs on that member's own account. When a member who hasn't connected an account sends one, it can bill to the organization; this is possible while the access toggle, which limits who can use Claude, is off, as it is by default. A group DM works differently: the work done there bills to the organization. Deepak should therefore look at group DMs and at DMs from members without connected accounts.